**When a Claude API harness should be append-only**

An application that only adds to a conversation, and never alters what it has already sent, is called append-only. That is the design to follow when calling Claude Haiku 5.5, Sonnet 5.5 or later, Opus 5.5 or later, Claude Mythos 5.1 or 5.2, or Claude Fable 5.1 or 5.2. On these models today, the Claude API verifies a replayed `thinking` block against the conversation that came before it, so rewriting earlier turns costs reasoning or fails the request. The name for this behavior is preserved thinking.